# Questions about limiting a Claude Code session's reach

**Can I stop Claude's file tools from reading outside the project, whatever mode someone picks?**
Set `permissions.blockReadsOutsideWorkingDirectories` to `true`. The file tools then refuse reads outside the session's working directories, meaning its primary directory and any added ones, under every permission mode, and `bypassPermissions` is no exception. Files that Claude Code itself needs stay readable. An MCP server is outside the key's scope and isn't limited in which files it opens.

**Can I control where a session relocates?**
Yes. The `/cd <path>` command moves a session to a different primary working directory, and `Cd` permission rules let you restrict or disable its targets.

**Could `/cd` into an unfamiliar folder activate its settings without review?**
For a directory that isn't trusted yet, Claude Code v2.1.246 and later shows a trust prompt that names the allow rules, additional directories, hooks, and helper commands those settings would turn on. Accepting completes the move, and declining keeps the session in its current directory.

**A developer wants a subagent hook's approvals to count in auto mode. What does that involve?**
Auto mode, in which a classifier reviews actions, ignores an `"allow"` from `PreToolUse` and `PermissionRequest` hooks in skills, commands, and subagents on v2.1.345 or later. For a trusted hook, the developer can move it to a settings file. If your organization blocks users' own hooks, the developer needs an administrator to add it to managed settings. Review the hook with its wider scope in mind: once moved, it fires on matching calls even when the subagent isn't active, and calls it allows can skip the classifier.